# The string to replace

Late on a Friday, a freelance developer opens a client's recipe app. The client has forwarded a warning that the app's model is going away and asks exactly what has to be edited.

The app calls Claude Opus 4.5 on the Claude API, where the model retires on January 22, 2027. Anthropic's November 23, 2026 deprecation notice says to change the model in requests from this ID:

```
claude-opus-4-5-20251101
```

to this one:

```
claude-opus-5-5
```

A model ID is the string that tells the platform which model should handle a request. The edit is needed because requests to Opus 4.5 fail once it retires. These two IDs are for the Claude API; other platforms use their own model IDs, so a client on Amazon Bedrock or Microsoft Foundry needs that platform's ID instead. The migration guide lists further changes to test.